**Q: How do I make Claude Code block until a forked skill finishes?**

For a skill with `context: fork`, which runs in a subagent that can be backgrounded, set `background: false`:

```yaml
---
name: deep-research
description: Research a topic thoroughly
context: fork
agent: Explore
background: false
---
```

Claude Code also waits for the result without that setting in cases like these:

- You run with the `-p` flag or through the Agent SDK.
- `CLAUDE_CODE_DISABLE_BACKGROUND_TASKS` is set to `1`. This also turns off other background task features.
- You invoke a forked skill while an earlier invocation of the same skill is still running.
- A session-scoped scheduled task fires with the skill as its prompt.